Suppose a developer wants a `/ship` command that runs the tests and the linter ahead of a commit. They can ask for it in an ordinary sentence: "make me a /ship skill that runs tests and lint before commit." What they get from such a request is a skill, and asking Claude Code in plain words is the way the Claude Code communications kit suggests making one.